A bakery owner wants help chasing overdue invoices but has not connected any accounting software. She wonders whether her assistant will start a task that it cannot finish.

Anthropic's Small Business plugin, in the GitHub repository anthropics/knowledge-work-plugins, handles this through a file called `connector-map.md` in its `smb-router` skill, the router that picks a skill from a plain-English request. The connector map lists, for each skill, its required connectors, its optional connectors and its zero-connector fallback. A connector is a link to an outside tool such as a ledger. The router uses the map to avoid recommending something that will partially fail and to offer the fallback path instead. For the baker, the row for `invoice-chase` requires a ledger, and its fallback reads "AR CSV in, drafted reminders out," meaning an accounts-receivable export goes in and reminder drafts come back.